For a board-game café's rules assistant, which searches many rulebooks per question, a developer wants players to see brief progress lines. He also wonders whether he can view more detail while tuning the agent.

Claude Fable 5.2 returns its between-tool-call updates as `thinking` blocks, and the `thinking.display` setting decides what text they carry. The default, `"omitted"`, leaves them empty. Two values expose the updates:

- `display: "updates"` returns a short summary of each update. It is in beta and requires the `thinking-display-updates-2026-08-18` header.
- `display: "summarized"` returns the updates together with summarized reasoning.

The first suits the players' view, and the second gives the developer the additional detail. With either value, the client has to render the non-empty `thinking` blocks that arrive between tool calls, since showing `text` blocks alone would still hide the updates.